**Q: I'm new to this, and my manager wants a roster of everyone in our Anthropic organization with their email and what role they hold. Can I pull that from Python instead of copying it out of the Claude Console?**

Yes. The Claude Admin API, which manages members, workspaces, invites, and API keys programmatically, has a list method for organization members. In the Python SDK, call `client.organization.users.list` and loop over what it returns:

```python
import anthropic

client = anthropic.Anthropic()

users = client.organization.users.list(limit=10)

for user in users:
    print(f"{user.id}: {user.email} ({user.role})")
```

Each user has an `id`, an `email`, and a `role`. The loop fetches further pages automatically, so `limit=10` is the page size and the roster isn't cut off at ten people.